**Decision guide: after a failed Delete project call, is the project still intact?**

Two questions follow any non-200 response from Delete project, the Compliance API endpoint that Claude Enterprise organizations use to delete claude.ai projects. Did the call remove anything, and should it be sent again? The answers below apply to projects in the new projects experience.

*Question 1: was anything removed?*

- **409 Conflict:** Nothing was deleted. The endpoint returns this status when one of the project's sessions blocks the delete. A thread connected to the project owner's computer has such a session. Size can trigger the same refusal: a project with more than 5,000 sessions can also get a 409, again with nothing deleted.
- **429, or 503 with no error code:** Part of the work may be done. A project with many sessions can need several calls, and either response can arrive once some sessions are already gone. The failure does not bring them back.

*Question 2: should the call be repeated?*

Check three conditions in order and stop at the first one that holds:

1. The response carries `x-should-retry: false`. Do not send the call again.
2. The call timed out or returned a 5xx status. Send it again with backoff, meaning growing pauses between attempts.
3. The status is 429. Let at least `retry-after` seconds pass, send it again, and back off if another 429 follows.

Order matters when conditions overlap. A 503 that includes `x-should-retry: false` matches the first condition, so the header wins and the client stops, even though a 503 without the header would be retried. The same holds for a 429 that carries the header.

Delete calls need a Compliance Access Key with `delete:compliance_user_data` in addition to `read:compliance_user_data`.